**`client.beta.organization.providers.google.projects.data_controls` (Anthropic Python SDK, beta)**

This beta resource covers the data controls of a Google project and has two methods. `retrieve(project_number)` reads them with GET /v1/organizations/providers/google/projects/{project_number}/data_controls. `update(project_number, **params)` changes them with a POST to the same path. Each method identifies the project by `project_number`, and each returns `BetaGoogleManagedProjectDataControls`.

```python
# client: an SDK client; params: request parameters
controls = client.beta.organization.providers.google.projects.data_controls
controls.retrieve(project_number)
controls.update(project_number, **params)
```